Resumable Messages, which Anthropic released in beta on December 22, 2026, handles responses that stop early on the Claude Platform. It covers three endings: `max_tokens`, the server timeout and `pause_turn`. A response that ends in one of those ways can include a resumption token. The client returns the complete blocks together with that token, and Claude carries on from its stopping point. Using the feature requires the beta header `resumption-2026-10-08`.